Zocks works with the software a financial advisory firm already has. The AI assistant for financial advisors both reads from the tools the firm runs and writes back to them, so information moves in two directions. Its Claude Marketplace listing adds that Zocks comes with the controls and reporting needed to deploy it across the organization.